**Validating trace files without rendering a report**

Finding the common format mistakes in a hill-climbing flow's traces does not require generating `report.html`. In the claude-api skill's `/claude-api hillclimb` workflow, the full viewer can examine the recorded conversations and flag problems while skipping the rendering step. This capability belongs to `build-report.mjs`, as opposed to the lite builder `build-report-lite.mjs`, and is requested by adding `--check` after the flow argument:

```
build-report.mjs <flow> --check
```